`betas` is the argument of `client.beta.messages.create(...)` in the Anthropic Python SDK that carries beta headers as a list. For turn-scoped system messages, the beta `role: "system"` entries that the Claude API clears once a later user message exists, the list holds `"mid-conversation-system-clear-at-2026-08-21"`. It is passed next to the model, the token limit, the tool definitions (`tools`) and the conversation history (`messages`) in a Claude Fable 5.1 request.

```python
import anthropic

client = anthropic.Anthropic()

response = client.beta.messages.create(
    model="claude-fable-5-1",
    max_tokens=16000,
    betas=["mid-conversation-system-clear-at-2026-08-21"],
    tools=tools,
    messages=messages,
)
```